**A keyword router that guesses which questions are hard**

A home-brewing app scans each question for words like "calculate" or "diagnose" and, on a match, prepends "reason carefully" before sending it to Claude Sonnet 5. The word list keeps growing and still misjudges questions.

Claude Sonnet 5 already makes this judgment itself. Adaptive thinking, in which the model decides how much to think, is on by default for this model, so nothing needs enabling.

The developer's control is the `effort` parameter, which steers thinking depth. For Claude Sonnet 5 it defaults to `high` on both the Claude API and Claude Code. A level can be chosen for each workload, so the app can set one `effort` for its label-text writer and another for its fermentation troubleshooter, then drop the keyword list. Any request that omits the parameter runs at `high`.